# Self-test: status codes and fields for Plugins API versions

These questions cover plugin versions in the Claude Enterprise Plugins API. A plugin version is the snapshot of a plugin's files that one upload creates.

**1. A script puts `1.5.0` in the `{version}` part of a path. Which status comes back?**

`400`. The value has no `pluginver_` prefix, and `1.5.0` is a `manifest_version`, not a version ID.

**2. The script is corrected to send a `pluginver_` ID, but the ID belongs to a different plugin. Now what?**

`404`. The prefix is valid, yet the ID does not identify a version of the plugin in the path.

**3. Is `latest` accepted as `{version}`?**

Only on endpoints that say so. `GET /v1/organizations/plugins/{plugin_id}/versions/{version}` takes it, while the `/content` download requires a version ID.

**4. An upload sends a 240 MB request body. What happens?**

`413`, the response for a body over 200 MB. New versions follow the upload requirements that apply when creating a plugin, and breaking those returns `400`.

**5. Two uploads fail with `409`. One has no `error_code`, and the other has `skill_name_taken`. Should both be retried?**

Retry the first one shortly, because another upload or a served-version change on that plugin is still running. The second needs a fix: the plugin is in the library marketplace, and the version adds a skill with the name of an organization skill. Rename the skill, or remove the organization skill in claude.ai.

**6. Where can you see the skills that a version holds?**

In its `components` array. Each entry has a `type`, a `name` and a `description` that may be `null`, with types such as `skill`, `mcp_server` and `command`:

```json
{ "type": "mcp_server", "name": "crm", "description": null }
```